Streamable HTTP is the primary transport that Claude.ai's integration with the Model Context Protocol (MCP) is optimizing for, ahead of Server-Sent Events (SSE). The claim is made in a deprecation notice about SSE that is marked as a draft needing comms review. That notice is the file `drafts/announcement-sse-deprecation.md` in anthropics/claude-ai-mcp, the GitHub repository that serves as the communication hub for MCP integration in Claude.ai.